**How do I change the byline Claude Code puts on my commits and pull requests? I found `includeCoAuthoredBy` in an old config.**

Use the `attribution` setting. Claude Code 2.0.62 added it as the way to customize the bylines that appear on commits and on pull requests (PRs), and the same release deprecated `includeCoAuthoredBy`, the setting you found. From 2.0.62 onward, `attribution` is the one that replaces it.

That version also changed multiple-choice questions in Claude Code: a recommended option gained a "(Recommended)" indicator and was moved to the top of the list of choices.